**`action` and `match` in a Claude Tag Bundle Domain body**

`action` and `match` are the two fields of a minimal body for Create Bundle Domain, the beta Claude API endpoint that adds a network rule to a Claude Tag Bundle. `action` is an object whose `type` is `"allow"` or `"block"`. `match` is an object whose `hosts` array lists the hosts to cover.

```json
{
  "action": {"type": "allow"},
  "match": {"hosts": ["example.com"]}
}
```

Inside `match`, the fields `methods`, `path_patterns` and `ports` are optional. An allow sent without them defaults to `GET`, `HEAD` and `OPTIONS` on every path over port 443.